**Any recent details on Zoom RTMS for transcript language, keep-alives, or pulling one person's camera?**

A March 2026 note in the Realtime Media Streams (RTMS) quickstart of the Zoom plugin for Claude covered all three. It said that transcript handshakes supported `src_language` plus `enable_lid`. It put the media socket's keep-alive tolerance at about 65 seconds. On video, it said that RTMS supported one selected participant camera stream at a time, using `VIDEO_SINGLE_INDIVIDUAL_STREAM` together with `VIDEO_SUBSCRIPTION_REQ`. These points describe RTMS as of March 2026.